**The Life of an Agent Requirement Document**

One artifact links discovery, design, and the first build in the agent playbook of Anthropic's forward deployed engineering (FDE) team (December 7, 2026): the Agent Requirement Document, or ARD. It resembles a product requirement document and comes out of discovery sessions. Its seven sections address the business problem and impact; the current-state workflow; the proposed agent scope; guardrails and human review; evaluation and success criteria; security and governance; and roles, risks, and timeline.

As a draft, the ARD serves as an early warning. It hints at a scope too narrow to scale or too wide to be technically feasible. Risks and dependencies raised in its sections get an owner and time for resolution during the build, whereas the FDE team says that the same issues appearing a week before go-live typically push out the timeline.

Once discovery closes, agent design starts from the ARD. The team suggests first reimagining the end-to-end workflow with an agent in it and planning early for related workflows that depend on it. The resulting target state records which steps the agent takes, which remain with people, what those people will do differently, where someone reviews the agent's work, and what becomes of a case it cannot handle. The architecture for that workflow then defines triggers, tools, decision points, escalation paths, and the split into sub-agents and tools. "Building effective agents" lists the composable patterns the team reaches for first.

In Step 06 the ARD joins the standard operating procedure (SOP) as the basis of the first agent spec. The "day zero" prototype combines a system prompt, skills capturing how the work is done, tools for reaching company systems, and knowledge, all of which are refined later during hillclimbing against evals.